**`usage.list_cost` as the baseline for a new cap**

`usage.list_cost` on a Claude Managed Agents (beta) session reports its consumed cost at public list rates. It is the figure to start from when raising the budget of a paused session. The old `max_list_cost` is a poor baseline, because consumed cost usually sits a fraction past the old cap by the time the session pauses. Set the new `max_list_cost` a cent or more above `usage.list_cost`. That margin is needed because the reported value is rounded and can sit a fraction below the exact cost that the check uses.